**Q: Surely the overnight Morning plant pulse in Claude for Manufacturing needs a live maintenance connector to be worth running?**

It doesn't, according to the daily-production-report skill in Anthropic's Claude for Manufacturing plugin. Morning plant pulse is Chain 3, the scheduled sequence of skills that produces the report overnight. The skill says Chain 3 is unaffected in any meaningful way when no CMMS (maintenance management system) connector is live, because it is an overnight batch and export cadence is already the right cadence for it. The freshness banner, the required notice near the top of the report, names maintenance as export-sourced so that nobody assumes the maintenance data is live.